**`stop_reason is None` on a streamed reply (Anthropic Python SDK)**

A `stop_reason` of `None`, read from `stream.get_final_message()` after the `stream.text_stream` loop, means a streamed Messages API reply ended early without raising an error. Raising a custom `Interrupted` exception sends that case to the same handler as `anthropic.APIError` and `httpx2.TransportError`, where the resume logic lives. SDK versions before 1.0 use `httpx` in place of `httpx2`. Resuming from saved text works for text only, on Claude 4.6 and later models.

```python
import anthropic
import httpx2


class Interrupted(Exception):
    """An error this script raises itself."""


client = anthropic.Anthropic()
question = "Explain what a load balancer does."
partial = ""

try:
    with client.messages.stream(
        model="claude-opus-5-5",
        max_tokens=1024,
        messages=[{"role": "user", "content": question}],
    ) as stream:
        for text in stream.text_stream:
            partial += text
        final = stream.get_final_message()
        if final.stop_reason is None:
            raise Interrupted("ended early")
except (
    anthropic.APIError,
    httpx2.TransportError,
    Interrupted,
) as error:
    print(f"\n[interrupted: {error}]")
    # Resume logic goes here.
```